**`.claude/settings.local.json` for sandbox settings**

`.claude/settings.local.json` holds Claude Code settings for one project, including settings for Bash sandboxing, which limits where Claude's shell commands write and which hosts they reach. Entries in this file do not always take effect, because Claude Code can ignore them. Two example triggers come from managed settings: `allowManagedDomainsOnly` set to `true`, or `allowUnsandboxedCommands` set to `false`. Other cases can exist beyond these two.